**Q: I've been reviewing software vendors for years, and I figured Anthropic looks at privacy law the way any generic SaaS company would. Does the fact that it builds AI come into it at all?**

It does come into it. Anthropic says that it assesses worldwide privacy laws and regulations, together with its customers' needs, in the unique context of artificial intelligence and large language models. The AI setting is an explicit part of how the company describes its approach, so both the legal requirements and what customers need are considered against that background.

This assessment belongs to what Anthropic calls a holistic approach to data privacy and security. If your review needs detail on how personal data is handled, read Anthropic's Privacy Policy, Data Processing Addendum and Help Center articles.